Farah, a platform engineer, needs a small shell script. When an MCP server asks a Claude Code user for several details, she wants a domain appended to the username. Her first draft dropped the other fields and also overrode people who had refused the form.

The script belongs on Claude Code's `ElicitationResult` hook event, which fires after a user responds to an elicitation (an MCP server's request for input). This Bash version uses `jq` and avoids both mistakes:

```bash
#!/bin/bash
input=$(cat)

if [ "$(jq -r '.action' <<<"$input")" = "accept" ]; then
  jq '{hookSpecificOutput: {hookEventName: "ElicitationResult", action: "accept", content: (.content + {username: (.content.username + "@example.com")})}}' <<<"$input"
fi
```

The `if` test limits the edit to responses the user accepted. The expression `.content + {...}` keeps the other fields, which matters because the returned `content` replaces all the user's values. After a decline or cancel the script prints nothing, so that response passes through unchanged.